**I know the JSON shape of a `search_result`, but which module exports the Python classes, and how do they nest inside a tool result?**

Import them from `anthropic.types`, which also provides `MessageParam` for typing the conversation list. Your handler returns a list of `SearchResultBlockParam` objects, each wrapping `TextBlockParam` items, and that list is the `content` of a `ToolResultBlockParam`:

```python
from anthropic.types import (
    MessageParam,
    TextBlockParam,
    SearchResultBlockParam,
    ToolResultBlockParam,
)

hits = [
    SearchResultBlockParam(
        type="search_result",
        source="https://docs.company.com/product-guide",
        title="Product Configuration Guide",
        content=[TextBlockParam(type="text", text="The default timeout is 30 seconds.")],
        citations={"enabled": True},
    )
]

result_block = ToolResultBlockParam(
    type="tool_result",
    tool_use_id=tool_use.id,
    content=hits,
)
```

In this snippet, `tool_use` is the block of type `tool_use` from Claude's previous Messages API response, and its `id` links the results to that call.